**Q: Our Claude Enterprise org has IP allowlisting enabled, so none of our artifacts can be viewed from outside our network. Correct?**

A: Not quite. The allowlist doesn't limit artifacts that are shared outside your organization. To keep artifacts behind it, go to **Organization settings > Artifacts** and turn off two settings: **External sharing** and **Email invitations outside your organization**.

Even after that, one exception remains. Any artifact that you individually allowed for external sharing stays available from outside the allowlist. So turning on IP allowlisting, an Enterprise-only feature, doesn't by itself close off external access to artifacts; you also need to manage those sharing settings and keep track of the individually allowed ones.